**Selective masking in Zoom Cobrowse**

Selective masking is a best practice in the Zoom plugin's customer support co-browsing guide for hiding customer data from the agent in a Zoom Cobrowse session. The guide's advice is to mask by default, unmask only if needed, and use the `.pii-mask` CSS class liberally. Any field carrying that class is masked, and the guide's `piiMask` settings list it among the selectors:

```javascript
const settings = {
  piiMask: {
    maskType: "custom_input",
    maskCssSelectors: ".pii-mask, .sensitive, [data-private]",
    maskHTMLAttributes: "data-private=true"
  }
};
```